**Where are project tag keys in the Anthropic TypeScript SDK?**

*Q: I can't find project tag keys under `client.beta.organization`. Am I missing a level?*

A: You are: they sit under `apps`. The beta resource is `client.beta.organization.apps.projectTagKeys`, and it offers two read methods.

```ts
const key = await client.beta.organization.apps.projectTagKeys.retrieve(
  projectTagKeyID,
  { ...params },
);
const keys = await client.beta.organization.apps.projectTagKeys.list({ ...params });
```

For one key, `retrieve` calls GET /v1/organizations/apps/project_tag_keys/{project_tag_key_id} and returns a `BetaProjectTagKey`. For the set of keys, `list` calls GET /v1/organizations/apps/project_tag_keys and returns a `BetaProjectTagKeysPageCursor`. The `apps` segment appears in the URL as well as in the method path.